**We let customers pick among Claude models. If I start sending system-role entries inside `messages`, will a model that lacks the feature just ignore them?**

It won't. Mid-conversation system messages, the `{"role": "system", ...}` entries appended to `messages` to deliver operator instructions during a conversation, are model-gated in the Claude API. A model without support returns a 400 error with this message:

```
role 'system' is not supported on this model
```

Because your customers choose the model, send these entries only when the selected model supports them. On a supporting model, the entry also has to be placed correctly: after a user message (or an `assistant` message ending in server-tool use), last in the list or followed by an `assistant` turn, and never as `messages[0]`.